**C# shop. Does the thinking that Claude Opus 5.6 does come out of `MaxTokens`, or is it counted separately?**

It comes out of the same limit. On Claude Opus 5.6, thinking counts toward `max_tokens`, which is spelled `MaxTokens` in C# and Go and `maxTokens` in Java and PHP. A low value can therefore cut off a long turn, so revisit the number when you migrate Messages API code.

The recommended starting points are 128,000 for agentic coding or 64,000 for other work at `xhigh` or `max` effort. Once you raise the limit that far, change how you receive the output too: stream the response at those limits.